**I've been working with the Zoom Meeting SDK for Web in Client View, and I assume muting everyone has the same rate limit as muting one person. Correct?**

No, the two limits differ. According to the zoom-meeting-sdk-web-client-view skill in the partner-built Zoom plugin for Claude, `mute()`, which mutes or unmutes a specific user, has a limit of 1 second, while `muteAll()` has a limit of 5 seconds. The skill lists four rate-limited methods on `ZoomMtg`, the global singleton that Client View uses:

| Method | Limit |
|---|---|
| `join()` | 10 seconds |
| `callOut()` | 10 seconds |
| `mute()` | 1 second |
| `muteAll()` | 5 seconds |

The longest limit in that list, 10 seconds, applies to both `join()` and `callOut()`.